Suppose a team shares one `.claude/settings.json`, some members run Claude Code versions earlier than v2.1.281, and the team wants no commit trailer, pull request text, or session link. Writing `"attribution": false` would make the older versions skip the file. The compatible approach keeps `attribution` as an object: an empty string for `attribution.commit`, an empty string for `attribution.pr`, and `false` for `attribution.sessionUrl`.